**Recursively deleting the project folder from PowerShell in Claude Code**

Wiping out the folder a Claude Code session is working in, or a folder above it, is not blocked unconditionally in the PowerShell tool. In a permission mode that asks, you see a prompt. In `auto` mode the command goes to the classifier model for review, and in `dontAsk` mode it is denied. Under `bypassPermissions`, a mode meant only for isolated containers and VMs, the check doesn't run at all. If the folder is also a system path, such as your home directory, the earlier denial wins. The rule covers `Remove-Item` used with the `-Recurse` flag.